Import errors pile up in a pet-adoption matching app because its developer keeps guessing which module each tracing class lives in. OpenTelemetry tracing for the Anthropic TypeScript SDK, in a setup that prints spans (timed records of work) to the console, draws on four OpenTelemetry packages next to `@anthropic-ai/sdk`:

```typescript
import Anthropic from "@anthropic-ai/sdk";
import { context, propagation, trace } from "@opentelemetry/api";
import { AsyncLocalStorageContextManager } from "@opentelemetry/context-async-hooks";
import {
  CompositePropagator,
  W3CBaggagePropagator,
  W3CTraceContextPropagator,
} from "@opentelemetry/core";
import {
  ConsoleSpanExporter,
  SimpleSpanProcessor,
  TracerProvider,
} from "@opentelemetry/sdk-trace";
```

Each package has its own job. `@opentelemetry/api` supplies the three objects used for global registration. `@opentelemetry/context-async-hooks` holds the context manager that lets SDK spans nest under the app's spans. The propagator classes behind the `traceparent` and `baggage` headers come from `@opentelemetry/core`. The provider, span processor and console exporter all come from `@opentelemetry/sdk-trace`.